Most messages to a ski resort's trail-report bot ask whether a lift is open, but a few want a whole day's route for mixed skill levels. The developer has settled on the Haiku family and sells the bot to resorts on Google Cloud and Microsoft Foundry.

Adaptive thinking handles that mix, since Claude determines for each request whether to think and how long. Claude Haiku 5.5 is the only Haiku model listed for it. Through the Messages API, it is available on Claude Models on Google Cloud (Google managed), Microsoft Foundry (hosted on Anthropic), and Microsoft Foundry (hosted on Azure), so one model covers all three.

```json
{"thinking": {"type": "adaptive"}}
```

One caution applies to tuning: on Claude Haiku 5.5, a prompt doesn't reliably reduce thinking. Lower effort, the calibrated level that steers thinking, instead.